**Swapped the thinking type to adaptive. Keep my token budget next to it as a ceiling?**

*I'd like Claude to decide when to reason, but I also want my old `budget_tokens` value as a safety cap. Can both go in the request?*

No. Adaptive thinking, the mode in which Claude decides per request whether to think and for how long, takes no `budget_tokens`. Code built around a fixed budget needs changes, and Anthropic's extended thinking migration guide covers them. In the Python SDK, the adaptive request carries only the type:

```python
response = client.messages.create(
    model="claude-opus-5-6",
    max_tokens=16000,
    thinking={"type": "adaptive"},
    messages=[{"role": "user", "content": prompt}],
)
```

Here `client` is `anthropic.Anthropic()` and `prompt` is your text. To influence depth without a budget, set the effort level, which is the main control over how often and how deeply Claude thinks.